Claude Models on Google Cloud (Anthropic managed) offers on-demand compaction in beta through the Messages API. With this feature, a request carrying the `compaction` parameter gets a summary of the conversation back. Seventeen models support it on this platform: Claude Fable 5.2, Mythos 5.2, Fable 5.1, Mythos 5.1, Fable 5, Mythos 5, Opus 5.6, Opus 5.5, Opus 5, Opus 4.8, Opus 4.7, Opus 4.6, Sonnet 5.6, Sonnet 5.5, Sonnet 5, Sonnet 4.6, and Haiku 5.5.